Hana enabled tool output capture in Claude Code with `OTEL_LOG_TOOL_CONTENT=1`, yet some tool spans in her traces have no output attached. A failed call, a screenshot Claude read and one web search are all blank.

These gaps are expected in Claude Code's OpenTelemetry traces (beta). The `tool.output` span event on the `claude_code.tool` span is written from a tool call's successful return, so any call that raises an error records nothing. Among calls that do return, Claude Code skips tools other than Read, Edit, Write, Bash, WebFetch, WebSearch and MCP tools. It skips a Read that returns something other than file text, such as an image or a PDF. Edit and Write need `OTEL_LOG_TOOL_DETAILS=1` too. It also skips a WebFetch or WebSearch call moved to the background so a waiting message could reach Claude, and the result arriving later goes unrecorded.